The menu-translation worker at a food-hall ordering app has the Kubernetes subject `system:serviceaccount:prod:worker`. A sibling, `system:serviceaccount:prod:worker-batch`, should stay locked out of the Claude API, and the developer worries that a match on the first name will let the second through.

In Workload Identity Federation, a federation rule sets the conditions that a workload's signed JWT must satisfy before Anthropic mints an access token. Despite its name, the rule's `subject_prefix` matcher is an exact match unless the value ends with a trailing `*`.

- `system:serviceaccount:prod:worker` matches only that subject, so the batch sibling does not pass.
- `system:serviceaccount:prod:worker*` is a prefix match and would cover both subjects.

The developer enters the value without the asterisk. Any other matchers configured on the rule must pass as well.